Chloe leads product at a software company and wants Claude to get better at working with her company's application. She asks whether any other software maker has published reusable instructions for that purpose that she could look at.

The Partner Skills section of the anthropics/skills README addresses this. Skills are folders of instructions, scripts and resources that Claude loads dynamically, and Anthropic writes there that "Skills are a great way to teach Claude how to get better at using specific pieces of software." It adds that as it sees good example skills from partners, it may highlight some of them in that list.

The partner highlighted is Notion, with a link titled "Notion Skills for Claude" hosted on notion.so. Chloe can follow that link from the README to see a partner's example before her team drafts a skill for its own application.